Odile maintains an MCP server whose users set very narrow mail filters that match once a month. She keeps connections alive with `: keepalive` comment lines, but her clients' saved positions stay weeks old because no event ever updates them.

The MCP Events extension (SEP-3415, created 2026-10-05) puts a position in the keepalive itself. On an `events/stream` push stream, the `cursor` in `notifications/events/heartbeat` marks how far the server has checked, so the client's persisted cursor moves forward even when nothing matches:

```json
{"jsonrpc":"2.0","method":"notifications/events/heartbeat","params":{"cursor":"historyId_99850","_meta":{"io.modelcontextprotocol/subscriptionId":1}}}
```

For event types without replay support, `cursor` is `null`. On Streamable HTTP this message is sent as an SSE `data:` frame. The SSE comment form is not used because it cannot carry cursor state, so Odile should replace her comment lines with this notification.